**Questions and answers: private and illiquid holdings in portfolio-rebalance-review**

The portfolio-rebalance-review skill in Claude for Financial Advisors vets holdings with a data-sanity gate and then analyzes drift from a target allocation. Several of its rules bear on private funds.

*A private fund is up several multiples within months of funding. Is the figure used?* Only after the advisor confirms the mark (the valuation). The Magnitude check flags gains implausible for the asset type and time held. A valuation dated before the position's first funding or contribution transaction trips the Temporal check.

*What if that fund accounts for the whole household return?* The Aggregation check looks for sleeve (asset-class bucket) or household returns materially inconsistent with the sum of their parts. One position driving everything while the rest is flat or negative counts as a signal, not a fact.

*How are older valuations handled?* Staleness flags an as-of date materially older than the rest of the portfolio, which is common for illiquid holdings priced less often than public ones.

*Can a fund be counted twice, or left out?* Duplication catches a fund-level position pulled alongside its lookthrough decomposition into underlying constituents, and a held-away account already visible through the primary connector. Completeness flags missing cost basis, quantity or sleeve tag, so the position is not silently excluded from drift or tax calculations.

*Does a breach in an illiquid sleeve produce a trade?* No. The default rebalancing band is ±5% absolute or the firm's stated band, and private equity, venture and real assets typically carry a wider one. Such a breach can't be traded back, so Claude surfaces it as commitment-pacing context.

*What about a very large single position?* One above 10% of the household is flagged, with the threshold named as this review's own and never as standard. Cash drag and style drift within an asset class are flagged too.